After moving a real-estate listing generator from the Claude API to Claude Models on Google Cloud (Google managed), a developer notices that only one of two experimental features still works. His raw requests look like this:

```http
anthropic-beta: feature1
anthropic-beta: feature2
```

The `anthropic-beta` header enables betas, which are experimental Claude features. On the Claude API the repeated form worked, because that API reads every copy of the header. Claude Models on Google Cloud (Google managed) reads only one and ignores the rest, so any beta in the other headers has no effect.

The fix is to merge the names into a single header with commas between them:

```http
anthropic-beta: feature1,feature2
```

The Claude API accepts this form too, so the same header line serves both platforms.